**`shortcuts_list`, `shortcuts_execute` and `javascript_tool`**

`shortcuts_list` and `shortcuts_execute` were built-in Claude in Chrome tools in Claude Code: the first listed shortcuts saved in the extension and the second started them. Claude Code 2.1.319 (November 6, 2026) removed both. The same release improved another Claude in Chrome tool, `javascript_tool`, so that results of up to 60,000 characters stay in the conversation instead of being saved to a file.